A freelance translator installs a new plugin and immediately asks for a summary of her day, although she has not yet linked her mail, chat or files to it. She wonders what will come back.

With the digest skill in Anthropic's Enterprise Search plugin, Claude checks for connected sources before gathering activity. A digest is built from activity in those sources, so it needs at least one. When none are connected, the skill tells Claude to guide the user with this message:

```
To generate a digest, you'll need at least one source connected.
Check your MCP settings to add ~~chat, ~~email, ~~cloud storage, or other tools.
```

The names that start with `~~` are placeholders for tool categories. The translator's next step is to open her MCP settings, where tools are connected, and add chat, email, cloud storage or another tool.